**Q: We're sharing our playbook project in Claude with six reviewers. I was going to give everyone edit rights and drop incoming drafts into the project files. Any reason not to?**

Two reasons. On Team and Enterprise plans you can share a Claude project so reviewers work from the same files, but **Can edit** carries more than file changes: editors can also change who has access. Keep it for the people who maintain the playbook. Second, everyone you share the project with can open its files. Leave counterparty drafts out of them, and attach each draft to the individual chat where you review it. The project files are the place for reusable material such as your playbook, form agreement, and fallback clauses.